The Claude plugins page, at claude.ai/customize/plugins, is the starting point for every way of adding a plugin (a package of skills, MCP connectors, commands and agents) to a Claude account. In claude.ai or the Claude desktop app, select Plugins in the sidebar to open it. If the sidebar shows Customize, select Customize and then Plugins. Another route is Settings > Plugins: scroll to the bottom and select Find and add more plugins, or select the Plugins link there if you have no plugins yet. The plugins you have already added are listed at claude.ai/customize/plugins/yours.